A settings key with a dot in it, such as `console.timezone`, is written as nested levels in the settings file of a self-hosted Claude Managed Agents server. This holds for the keys of risk detection, the feature that flags risky agent sessions. On Kubernetes, the keys sit under `config` inside the `server` block you already have:

```yaml
server:
  config:
    console:
      timezone: UTC
```

When a `console` or `risk_detection` section exists already, add the key there. Each edit has to be applied afterward.